**MCP charter file is filled in. Anything to run before I push?**

Yes, run this command first and push afterwards:

```bash
npm run prep
```

That step comes after you have copied `.github/CHARTER_TEMPLATE.mdx` into your charter file and replaced the placeholders. It applies to charters for Model Context Protocol (MCP) working groups and interest groups alike, which live in the `modelcontextprotocol/modelcontextprotocol` repository.

After the push, open a pull request that adds the charter file, a navigation entry under Working Groups or Interest Groups in `docs/docs.json`, and a line under "Current groups". A Core Maintainer will review that pull request.